After every deploy, the first bidder to ask an auction house's live chat about a lot waits noticeably longer than everyone after. The system prompt holds the whole sale catalogue. As a workaround, the developer sends a throwaway "hello" capped at one output token and discards the reply.

The Claude API has a direct method: pre-warming the prompt cache, which stores a processed prompt prefix for reuse. Send a request with `max_tokens: 0` at startup, or on an interval. The API runs prefill, meaning it reads the prompt without generating a reply, and writes the cache at the `cache_control` breakpoint. The first real request then avoids cache-miss latency.

This replaces the older `max_tokens: 1` workaround. The normal cache-write charge applies, the entry still expires with its TTL (time to live), and `stream: true` is rejected with `max_tokens: 0`.